**I paused all refreshes after a network failure cost us one customer. My test refresh on another customer got `invalid_grant`. Resume or stay paused?**

Stay paused and try a different customer. Pausing was the right move: in Linked billing (Claude Platform OAuth, beta), a lost network connection, a `5xx` or a timeout can mean that `auth.claude.com` has a fault. Once such a failure has made you stop refreshing one customer, more refreshes can cost more connections. Test with one customer at a time and act on the result:

- New tokens: resume the other customers' refreshes.
- `invalid_grant`: try another customer.
- Anything else: keep the rest paused, and handle that response by the normal rules for a failed refresh.